The `exchange` block is optional in the `oauth_exchange` credentials of a self-hosted Claude Managed Agents server. Leave it out when its fields, including `client_id`, `scope`, `params`, and `auth`, aren't enough for your OAuth token endpoint. Your HTTP callback then has to get the access token itself and return it in the `assertion` field of its reply. The server sends that value to the model gateway.

```yaml
inference:
  credentials:
    supplier: oauth_exchange
    assertion:
      url: "https://app.example.com/assertion"
      auth: { type: mtls, cert_file: /etc/callback/client.pem, key_file: /etc/callback/client.key }
```